**A config file that goes stale**

In a meeting-minutes service, a YAML file records how long a transcript each Claude model accepts, how long a reply it can write and which extras it supports. Someone typed the values in by hand, and nobody remembers to update them when the team tries another model.

Claude Platform's Models API makes that file unnecessary, because a program can ask for the same information while it runs. For every available model, the Models API returns:

- `max_input_tokens`
- `max_tokens`
- a `capabilities` object

The first two are the model's token limits, and `capabilities` tells the program which capabilities the model supports. The service can compare a transcript's size with `max_input_tokens`, respect `max_tokens` when it asks for a summary, and look in `capabilities` before turning on an optional feature.